So that lawyers can check where each finding came from, one in-house legal platform treats verifiability as a core design principle. Its integrated search brings up primary and secondary legal materials with full citations to particular statutes, regulations, and official guidance, and a separate feature ties conclusions straight to the underlying text. That feature is called Exact Quote, and it is part of GC AI.